**Q: Seeing `output_config.effort 'low' differs from the 'high' in effect before it` partway through a conversation. Both effort values are valid, so what gives?**

The values are fine separately. The Claude API is objecting to a per-message effort change made while thinking is off. On Claude Sonnet 5.5, thinking off means `thinking: {type: "between_tools"}`, and changing effort on a message in that mode returns a 400 like `messages.N: output_config.effort 'low' differs from the 'high' in effect before it; ...`.

Claude Haiku 5.5 has the same restriction: with thinking off, a per-message effort change is a 400. While thinking stays off on either model, hold one effort level across the messages, and choose `high` or below, since `xhigh` and `max` are refused with thinking off.